The Usage and Cost Analytics API cost endpoint reports a Claude Enterprise organization's spend across a date range and can group that spend by member. It comes first in a spend review, because it reveals which members deserve a look. `GET /v1/organizations/spend_limits/effective` comes second and shows the limit applying to each of them. The cost endpoint additionally requires the `read:analytics` scope. One Admin API key can serve both APIs when the primary owner selects every needed scope while creating it.